**We lost our copy of a vendor token. Can I read it back out of the Claude Tag Bundle where it's stored as a credential?**

No. The Claude Tag API (beta, Claude Enterprise organizations only) never returns a Bundle credential's secret in any response, including the one from creation. A new `bearer` credential names its header and leaves out the value:

```json
{
  "type": "bundle_credential",
  "id": "apc_01SvpyRQK3nN6eH9uhRA7n1q",
  "bundle_id": "capp_011CZkZjLP1cWxj5EtMmdgbq",
  "display_name": "Billing API",
  "allowed_hosts": ["billing.example.com"],
  "path_prefixes": [],
  "auth": {
    "type": "bearer",
    "headers": [{ "name": "Authorization" }]
  },
  "read_only": false,
  "last_used_at": null,
  "created_at": "2026-12-10T09:30:12Z",
  "updated_at": "2026-12-10T09:30:12Z"
}
```

What you get is descriptive data. For a freshly created credential, that includes the owning `bundle_id`, `read_only` set to `false`, `last_used_at` set to `null`, and the `created_at` and `updated_at` timestamps.